A junior associate preparing for a year-end review needs to know which of a client's gains are short-term and which are long-term, and he is unsure whether the firm's custodian data can answer that or only list what the client owns.

In the portfolio-rebalance-review skill of Anthropic's Claude for Financial Advisors plugin, the answer depends on two kinds of custodian data, used when the custodian is the routed system, meaning the one the review pulls from. The custodian's positions supply holdings with quantity and market value. Its tax lots, the separate purchases that make up a holding, supply per-lot cost, holding period and unrealized gain/loss.

The associate's question is answered from the tax lots: the skill uses those per-lot fields for the short- versus long-term split. Positions give the quantities and values, and lots give the cost and timing.